**Where most MCP integration bugs come from**

Vague tool descriptions and loose parameter schemas are behind most MCP integration bugs, according to guidance in Anthropic's anthropics/claude-plugins-official repository on GitHub. The reasoning is that whatever a server author writes in a schema or description goes straight into Claude's context, where it decides which tool gets chosen and with what arguments. Writing them is therefore a form of prompt engineering. The document that argues this is the tool-design reference of the `build-mcp-server` skill, part of the `mcp-server-dev` plugin.